**Paths of the Claude for Government Analytics API**

The Analytics API (beta) accepts GET requests at two paths:

- `/gateway-api/v1/organizations/analytics/usage` returns token usage.
- `/gateway-api/v1/organizations/analytics/cost` returns estimated cost.

Both sit on the Claude for Government host, meaning the domain name in the address of your organization admin portal. For the full address and a sample curl command ready to copy, open **Settings > Admin API keys** in that portal and look for **Calling the Analytics API**.